**Decision guide: which Zoom scope reads reports, legal hold files or whiteboard activity?**

Anthropic's knowledge-work-plugins repository contains the partner-built Zoom plugin for Claude, and that plugin's granular OAuth scopes reference lists the scope strings for Zoom API endpoints. This guide covers seven `read` scopes in three categories. Start from the data that the integration retrieves.

**Is it a Team Chat report?** Look under the `report:` prefix, not `team_chat:`. For "Get chat sessions reports", choose `report:read:list_chat_sessions:admin`. For "Get chat message reports", choose `report:read:chat_session:admin`; the string says `chat_session` even though the endpoint's name refers to messages. Only `:admin` forms are listed for these two.

**Is it a file belonging to a Team Chat legal hold matter?** The choice depends on whether the integration lists or downloads. To see which files a given matter has, choose `team_chat:read:list_legal_hold_matter_files:admin`. To download them, choose `team_chat:read:legal_hold_matter_file:admin`. The listing scope ends in the plural `files` before its suffix, and the download scope in the singular `file`.

**Is it Zoom Whiteboard archiving data?** Three endpoints apply:

- To list whiteboard sessions, choose `whiteboard:read:list_sessions`.
- To list session activities, choose `whiteboard:read:session`.
- To download an activity file, choose `whiteboard:read:archived_file`.

**Which form of the scope is available?** The whiteboard archiving endpoints are the only ones in this guide with a choice, since each is listed both unsuffixed and with `:admin`, as in `whiteboard:read:archived_file:admin`. The report scopes and the legal hold file scopes appear with `:admin` alone.